The agents, sessions and environments endpoints of Claude Managed Agents (beta) share one data handling status. Their paths are:

```
/v1/agents
/v1/sessions
/v1/environments
```

For all three, zero data retention (ZDR) is marked not eligible, apart from self-hosted Managed Agents under Legacy ZDR. HIPAA is marked not eligible as well, a status that reaches all Managed Agents sub-features.